# How to restrict Claude Code to your organization's permission rules

These steps are for an administrator who deploys managed settings and wants developers' own permission rules limited.

**1. Collect the rules you depend on.** The key you are about to set, `allowManagedPermissionRulesOnly`, restricts rules that come from user (`~/.claude/settings.json`), project (`.claude/settings.json`), local (`.claude/settings.local.json`) and `--settings` files, and from `--allowedTools`. It is not confined to allow rules. An ask or deny rule kept in a project file falls under it too, so look for all three kinds.

**2. Move those rules into managed settings and turn the key on.** The key takes a Boolean and goes in the managed scope only. This `managed-settings.json` carries one rule of each kind:

```json
{
  "allowManagedPermissionRulesOnly": true,
  "permissions": {
    "allow": ["Bash(npm run *)"],
    "ask": ["Bash(git push *)"],
    "deny": ["Read(./.env)"]
  }
}
```

Without the first line, or with it set to `false`, Claude Code goes on applying rules from user, project, local and `--settings` files alongside the managed set. Unset is the default.

**3. Review the sandbox separately.** One gap remains when the sandbox is on. A developer's `Edit` allow rules and `WebFetch(domain:...)` allow rules in those same files are still able to broaden what shell commands can write to and connect to, even though the key is `true`.

**4. Lock MCP servers with their own key.** The allowlist of MCP servers is outside the reach of `allowManagedPermissionRulesOnly`. To make the managed MCP allowlist the only one that applies, also set `allowManagedMcpServersOnly` in managed settings.